"Did I break the review tooling?" Tomás wrote in the project chat. He translates interface strings for a note-taking app and submits them from his own fork. The status line on his pull request read **No classifier result counts on this commit**.

That title belongs to the Claude Approvals check. It can appear on a fork's pull request for policy rules that use a classifier, such as Code Review, while no maintainer has vouched for a commit. Until someone with write access vouches, Claude Approvals counts no classifier's answer.

Tomás can't clear it himself, because the comment commands need write access. Outside observe mode, where the title would start with **(observe mode)**, a maintainer reads his change and comments `@claude approvals rerun` plus the latest commit's full SHA, with nothing else in the comment. Classifiers can then run for that commit, and are billed.